A mobile developer runs `claude` inside her project's Docker environment and chooses to log in with her Claude account. The browser accepts her login, then lands on a `localhost` connection error. A teammate's browser never opens at all.

Both symptoms have the same fix for the Anthropic sign-in to Claude Code in a dev container, the isolated environment their editor connects to. The terminal displays a paste prompt, with a login URL printed above it. Each of them copies that URL into a browser and signs in there. The browser then shows a code, which goes into the terminal's paste prompt.

This procedure applies to signing in with a Claude or Anthropic Console account. With Amazon Bedrock, Google Cloud's Agent Platform or Microsoft Foundry, Claude Code uses cloud provider credentials instead.